Advisor tool availability has three platform entries: the Claude API, Claude Platform on AWS, and Claude Models on Google Cloud (Anthropic managed). Through the tool, a faster, lower-cost executor model consults a higher-intelligence advisor model mid-generation and then continues its task with the plan or course correction it received. All three platforms offer it as a beta feature. It works with select models only, so model support needs checking on whichever platform is used.